**An unanswered MCP connector call next to `wait`**

Claude's response contains `wait` plus an MCP connector call that has no result yet. Reply without delay, just as you would if the companion were a custom tool call or a server tool call lacking a result. Reply at once, too, when no async call is in progress. Only a lone `wait` during running work should be left pending, until a result is ready, the user writes or time runs out. Async tools on the Claude API, available on supporting models, call this holding the wait call.